A real-estate brokerage has taken new headshots of its agents. Carmen, the office's part-time developer, must put each photo on the agent's Zoom profile, adjust a few of their options, and see what each agent is allowed to do.

Three paths in the Zoom Users API handle these jobs, as listed by the Zoom plugin in Anthropic's knowledge-work-plugins repository. A profile picture is uploaded with POST `/users/{userId}/picture` (operation ID `userPicture`) and deleted with DELETE on that path (`userPictureDelete`). A user's settings are read with GET `/users/{userId}/settings` (`userSettings`) and changed with PATCH on the same path (`userSettingsUpdate`). Permissions are read with GET `/users/{userId}/permissions` (`userPermission`), and GET is the only method listed for that path. Carmen would send one POST per agent for the photo, then read the settings with GET and update them with PATCH.